**A partial executor still has to answer everything**

An early prototype may implement just five browser operations, say `navigate`, `read_page`, `left_click`, `type` and `screenshot`, while the Claude API's browser use tool (`browser_toolset_20260801`) offers 27 members by default. A call for `key` or `find` can therefore arrive with no handler behind it. The same gap exists for a member you have disabled. In both cases, keep the `tool_use` block in your reply by returning an error result for it: a `tool_result` marked `is_error: true` whose text says what went wrong.